A QA tester is handed an issue tracker that an agent generated and needs a checklist of what must actually work. If the app is Canopy, the checklist is the functionality criteria in the Canopy build plan, `prompts/canopy/BUILD_PLAN.md` in Anthropic's archived riv2025-long-horizon-coding-agent-demo repository. Create, read, update and delete (CRUD) operations must work for projects, issues, sprints, labels and components. Drag and drop must be smooth on the board and backlog. Sprints must be created, started and completed with proper state transitions. Search must return relevant results in under 100ms, and filters must execute in a JQL-like query syntax, as in one of the plan's test scenarios:

```
priority = High AND labels = "urgent"
```

The tester also confirms that data persists in DynamoDB via the API, export/import restores correctly, keyboard shortcuts work throughout, and no data is lost under normal operation.